An agent's creator tries to unpause their agent on a self-hosted Claude Managed Agents server and finds they aren't allowed to, although no named administrator paused it. One explanation is the credential used for the pause. With the built-in roles, lifting an administrator's pause is reserved for administrators, and the server API key is treated as an administrator. A pause whose `paused_by` shows `"api_key_id": "server"` came from that key and needs an administrator to lift it.